Suppose a playbook installed in Claude Cowork is missing a check that always matters, such as flagging any deal over $100K that slipped two stages. The user tells Claude the correction and requests an update, and Claude revises the playbook. Keeping the revision takes one more step from the user, which is saving it. Correcting, updating and saving is how a skill, Cowork's reusable folder of files and resources, gets changed after installation.